**Q: After-hours inquiries: what happens to them with Claude for small business?**

The lead-response workflow can handle them, because Claude can work at all hours. In Anthropic's example, an inquiry that arrives at 9pm gets a reply offering two real meeting times, and those land in your CRM before you wake up. When you set up the Small Business plugin, the arrival of a new lead is one of the triggers you can choose for a workflow. How much oversight the process gets is your decision, since you choose how often Claude asks for approval.